**Q: Reading a flagged message through the Safety Cases API gives me a 400. I assumed that means my request is malformed, but it looks fine. What else could it be?**

On a message read, a 400 can come from your own key or bucket refusing the read. Look at `error.details.error_code`:

* `cmek_key_disabled`: the refusal came from your customer-managed key.
* `storage_bucket_unreadable`: the refusal came from your bucket.
* `customer_storage_refusal_unattributed`: either the customer-managed key or the bucket refused, and Anthropic can't determine which one, so inspect both.

Once you have fixed the cause, send the read again. Should the same error persist after that, contact your Anthropic account team.